To keep IDs out of version control, the developer of a storm-alert service for roofing crews deleted `organization_id` and `workspace_id` from her provider block. She figured that `ANTHROPIC_ORGANIZATION_ID` and `ANTHROPIC_WORKSPACE_ID`, already set on the runner, would fill the gap.

They don't. The Anthropic Terraform provider takes these two arguments from the provider block and nowhere else. The similarly named variables are federation environment variables and form part of the credential, as do a profile file's `organization_id` and `workspace_id` settings. A profile's `workspace_id`, for instance, names the workspace to sign in to.

On the Claude API she has to restore `organization_id`, which is required, and she adds the optional `workspace_id` if she wants the workspace checked as well:

```hcl
provider "anthropic" {
  organization_id = "00000000-0000-0000-0000-000000000000"
  workspace_id    = "wrkspc_00000000000000000000000"
}
```